**We've opted our AWS account in to Bedrock ZDR. Since the access request was once per account, I figure the retention mode is also a one-time setting. Correct?**

The retention mode is handled per region. For end-customer zero data retention (ZDR), set the account's mode to `none` in every AWS region you use, and only in accounts that have ZDR. Amazon Bedrock then blocks any model that would store requests or responses.

Check your models beforehand with the request under "Check a model's effective mode and allowed modes" in AWS's data retention guide. It exists only on the `bedrock-mantle` endpoint. If the account or project serves Claude Fable or was set up for Enterprise Frontier Safeguards, contact your Anthropic account team before any mode change.